The Figma connector for Claude, which is the Figma MCP server listed in the Claude marketplace, provides nine tools. In the order of its listing, they are `generate_diagram`, `get_design_context`, `get_screenshot`, `get_metadata`, `create_design_system_rules`, `get_variable_defs`, `get_code_connect_map`, `get_figjam` and `whoami`. The listing notes a current limit on `get_screenshot`: when called in Claude and Claude Code, it returns only a description of screenshots in Figma.